**Q: Can I write the first few words of Claude's answer myself so it just fills in a multiple-choice letter?**

Yes, on models that support it. The Claude Messages API calls this prefill: when the input `messages` end with an `assistant` turn, the response `content` continues directly from that turn, which constrains the output.

```json
[
  {"role": "user", "content": "What's the Greek name for Sun? (A) Sol (B) Helios (C) Sun"},
  {"role": "assistant", "content": "The best answer is ("}
]
```

The response `content` might then be:

```json
[{"type": "text", "text": "B)"}]
```

Not every model accepts this. On models that don't support prefill, a request that ends with a partial `assistant` response returns a 400 error, so confirm support for your model before relying on it.